A solo AI counsel often hesitates over whether a question is hers to settle or belongs to someone more senior, and she would like those lines written down.

The "Governance team and escalation" section of the practice profile does that in Anthropic's `ai-governance-legal` plugin (claude-for-legal repository). The cold-start-interview skill records the team and where it sits, the vendor relationship owner, and the AI risk owner, who may be the CISO, CPO, GC or a dedicated role. Then comes an escalation matrix:

```markdown
| Issue | Handle at | Escalate to | When |
```

It has six rows: new use cases at standard tier, elevated tier and high tier, vendor AI incidents, regulator inquiries, and employee AI misuse. The plugin's `/use-case-triage`, `/vendor-ai-review` and `/reg-gap-analysis` skills check this matrix before telling her to hand something up.